A confirmation sent to a Claude Managed Agents session has to say two things: the verdict, and which call it is for. In PHP SDK 1.0.0 and later these are the named arguments `result` and `toolUseID`, spelled with a capital `ID`. Take the identifier from `$event->id` on the paused `agent.tool_use` or `agent.mcp_tool_use` event. The class whose `with()` accepts them is imported like this:

```php
use Anthropic\Beta\Sessions\Events\ManagedAgentsUserToolConfirmationEventParams;
```